A credit officer has just signed off on a spread in Claude for Excel and dreads the next step. She starts typing a long recap of the deal, the ratios that flipped and the exceptions for committee, so that the memo draft will be accurate.

That recap is unnecessary. The conversation in Claude for Excel carries into Claude for Word. When she opens the credit memo template there, Claude already knows which ratios moved and which exceptions she decided to surface. A short instruction is enough:

```
draft the credit summary and the exceptions section
```

Both add-ins must be installed. The carry-over applies to the Excel-to-Word step; the earlier move from Claude Cowork into Claude for Excel works differently, because Claude for Excel begins its own conversation and needs a pasted brief.